Trading comps come before the discounted cash flow valuation when Claude follows the DCF command, because the comps are used to inform the model's assumptions. For that first stage the instruction is to load `skill: "comps-analysis"` and build the comparable company set; only then does the command have Claude load `skill: "dcf-model"` to construct the valuation itself. This two-skill chain is written into the DCF command of the financial-analysis plugin in Anthropic's anthropics/financial-services GitHub repository.